Every sandbox values file needs the same edit when a cluster's images are already placed on its nodes and self-hosted Claude Managed Agents on Kubernetes moves up from 0.16.0 or an older release. Leaving the edit out means that sandboxes fail to start. A deployment with several sandbox values files makes the change in each one: `image.pullPolicy` is set to `IfNotPresent`.